**A handful of questions versus a long list**

A handful of independent questions that need heavy reading and a long list of them are handled differently in the Claude Managed Agents (beta) research example. For the handful, the lead spawns the "Web researcher" worker several times in parallel, giving every spawn one self-contained task in its own thread. Once the questions outnumber what a few spawns can cover, the lead starts a workflow run, the mechanism suited to work with many pieces, and the run gives each question to "Web researcher". The coordinator decides when to use its delegation tools, and this guidance reaches it through the lead's `system` prompt.